Rosalind has decades of medical history across many clinics, but today she has one narrow question about last week's thyroid test. Her habit is to retype the single result by hand, assuming that a linked record would bring everything into the chat.

The HealthEx connector for Claude makes the retyping unnecessary. When she asks a health-related question, Claude pulls only the data it needs to answer that specific question. Her full health record isn't accessed unless it is relevant to what she is asking. She can simply write "Help me understand my most recent lab results" and let Claude fetch what applies.

HealthEx is available to Claude Pro, Max, and Ultra users in the United States. Claude explains the results, and her physician remains the person to consult for medical decisions.